A general counsel has been asked to help organize the company's yearly breach rehearsal and wants to know what it should look like and who should attend. In "Seven security projects for defenders to start now" (December 18, 2026), Anthropic recommends a tabletop exercise with five incidents in the same week. Anthropic suggested this format in an earlier guide and said it still considers it the right exercise. The attendees should include the key incident response personnel along with legal, communications, and the executives who would have to make the hard calls. The exercise should also add a scenario in which a key supplier or the company's identity provider is the one compromised. For materials, the post names CISA's tabletop packages and NIST SP 800-61 Rev. 3 as good places to start.